A deal partner changes one assumption in a buyout spreadsheet and expects every dependent number to move with it. A result that was typed in would stay where it is. The lbo-model skill in Anthropic's anthropics/financial-services repository makes this a core principle for LBO (Leveraged Buyout) models: every calculation must be an Excel formula, and Claude must never compute a value in Python and hardcode the result. The reason given is that the model must be dynamic and update when inputs change.

With the openpyxl Python library, the difference looks like this:

```python
cell.value = "=B5*B6"   # formula string: correct
cell.value = 1250       # computed result: not allowed
```

The skill also tells Claude to use proper cell references and never to type numbers that should come from other cells.